Shopify AI Toolkit, Shopify's plugin in the claude.com marketplace, spreads its 18 skills across seven areas. According to its listing, these are documentation search, API schema access, validation of GraphQL and Liquid code, Hydrogen storefronts, Polaris UI extensions, store management via CLI (command-line interface), and onboarding guidance. The onboarding guidance is meant for two audiences, developers and merchants.